The Binder Gauntlet guide from Anthropic lists five hand checks to complete before anyone orders or expresses a miniprotein design or shows it outside the team. First, open several design models next to the target structure and confirm the binder sits on the claimed site with a plausible interface. Second, search every sequence against public databases and your own collections for close matches to known proteins and existing binders of the target. Third, read the developability table against your expression system's rules. Fourth, read the "not checked" section against your diligence list. Fifth, confirm the held-out predictor's verdict was applied.